A support engineer, Ravi, pastes a message ID into his team's review tool and gets "not found". He can see the same ID in the application's logs, so he assumes the tool is broken and starts writing a bug report.

The tool calls Get Review Item, the beta Compliance API endpoint `GET /v1/compliance/review/items/{item_id}` in the Claude API, and a 404 from it has several possible meanings. The message may not exist, it may not be flagged, or it may not be readable with the credential in use.

A flagged message can produce a 404 as well. That may happen when the message is outside the credential's organization, or when it belongs to your end customer's user profile or Workspace. Ravi should check whether the message was flagged at all and which organization his credential belongs to before concluding that the ID is wrong.